**My user typed "pull up the pricing page for that vendor" with no link, and Claude's web fetch came back with an error instead of the page. Why can't it just go to the address?**

The web fetch tool on the Claude API checks where a URL came from before retrieving anything. For security reasons, the address must already be in the conversation by one of three routes: a user message, the result of a client-side tool (one your application runs), or an earlier web search or web fetch result. Your user supplied no link, so nothing qualified, and the error code is `url_not_in_prior_context`. Either have the user paste the URL, return it from one of your own tools, or enable web search so that its results can supply the address.